**Test plan: a `user.interrupt` helper for Claude Managed Agents (Python SDK)**

The helper below wraps interrupts for Claude Managed Agents (beta) sessions. The Python SDK sets the `managed-agents-2026-04-01` header on `client.beta.sessions.*` calls automatically.

```python
def interrupt(session_id, thread_id=None):
    event = {"type": "user.interrupt"}
    if thread_id is not None:
        event["session_thread_id"] = thread_id
    client.beta.sessions.events.send(session_id, events=[event])
```

Each case puts a thread (one agent's event stream within the session) into a known state and checks the result.

**Case 1: child thread with two pending tool calls, in `requires_action`.** Assert that both calls receive an error tool result reading `"Tool execution was interrupted before completion. Please retry."` Assert next that `session.thread_status_idle` arrives again with `stop_reason: end_turn`. The test should not wait for model output, because the server does not sample the model here. Use an ordinary subagent thread for this case, since a workflow run's thread is governed by separate dynamic-workflow interrupt rules.

**Case 2: thread idle with `end_turn`.** Expect no change; the interrupt is a no-op.

**Case 3: thread idle with `budget_reached`.** Expect the same no-op.

**Case 4: terminated thread.** Pass its ID as `thread_id` and expect a 400 error. Callers of the helper need to handle this failure separately from the no-ops in cases 2 and 3.

**Case 5: self-hosted environment after a worker failure.** Make the worker fail its claimed work item, for example with a memory-store mount error. The session sits `idle`, yet the interrupt is not a no-op: it re-queues the work. Assert that the next worker claim retries the item. This case is the reason the helper must not skip the send merely because the session reports `idle`.